A developer who prefers naming hosts one by one over setting broad flags can do so only partly in Claude Managed Agents. Under `limited` networking, which denies access by default, each MCP server domain may be named individually and the MCP flag left out. Using `packages` offers no such option, since naming the registry is not enough and the request gets a 400. This block combines a named MCP host with the flag that cannot be skipped:

```json
{
  "networking": {
    "type": "limited",
    "allow_package_managers": true,
    "allowed_hosts": ["mcp.example.com"]
  }
}
```

So `allowed_hosts` replaces `allow_mcp_servers` but never `allow_package_managers`.